An uncertain answer is never taken as permission when openshell-policy checks a Claude Managed Agents sandbox policy with the NVIDIA OpenShell prover. A result of `unsupported`, `inconclusive`, `invalid_input` or `error` fails the proof just as `exceeds_boundary` does, and the exit code has to match what the result says. One prover result alone lets the proof pass: `within_boundary`.